**Prompt or model: where a low eval score comes from**

An eval is a set of test cases, each an input paired with its expected answer. The accuracy floor is the lowest eval score that a team accepts before it uses a model. A score under that floor reports that too many cases went wrong, and it reports nothing about the cause. The model may lack a capability, or the prompt may have left something out. Reading the failed cases is how the two are told apart.

Claude Academy's Introduction to Evals course recommends examining the prompt first, and the reason is cost. Moving to a bigger Claude model makes every later request more expensive. Editing a prompt takes a few minutes, and the edit can be tested immediately against the same eval.

The course lays the work out in five steps:

1. Read the failed cases and find what they have in common.
2. Choose fixes for the unsupported answers, meaning the answers that the input document doesn't back up.
3. Write those changes into the prompt.
4. Rerun the same cases on the same models.
5. Check every column of the results, then decide on an upgrade.

These steps form a loop. As long as each prompt change moves the score, the team keeps editing and rerunning. The loop ends in one of two ways. If the score clears the floor, the current model stays and no upgrade is needed. If the score stops moving while it is still short of the floor, the model lacks a capability, and that plateau is the point at which paying for a bigger model is justified.